**Code Review: "Opt Out of Anthropic Model Training"**

**The change.** A company runs `www.example.com` and `shop.example.com` and wants both opted out. The pull request adds a firewall rule that blocks the IP addresses of Anthropic's crawlers. It also adds the following to robots.txt, the file of crawler rules, in the top-level directory of `www.example.com`:

```
User-agent: ClaudeBot
Disallow: /
```

**Comment 1: The bot is the right one.** ClaudeBot collects web content that could potentially contribute to training Anthropic's generative AI models, to enhance their utility and safety. Restricting it signals that the site's materials should be left out of Anthropic's AI model training datasets. The signal concerns the site's future materials, so the pull request description should say so.

**Comment 2: The rule is correct, but a subdomain is missing.** `Disallow: /` in the top-level robots.txt file blocks the bot from the entire website. The rule has to be added for every subdomain being opted out, so please add the same two lines for `shop.example.com`.

**Comment 3: Remove the firewall rule.** Opting out requires modifying robots.txt. Blocking the bots' IP addresses impedes Anthropic's ability to read that file, so the firewall rule works against the rule above. IP blocking may not work correctly or persistently guarantee an opt-out.

**Comment 4: Keep the IP list for identification.** The address list that Anthropic provides is still useful when reading logs. When a crawler's source IP address appears on it, that indicates the crawler comes from Anthropic.

**Status:** Changes requested for comments 2 and 3.